A developer of brewery production software is writing a small HTTP client for the recurring agent jobs that plan fermentation tank use. Creating a job works. She now needs routes for editing one, halting it, resuming it, retiring it and firing it on demand, and her habit is to reach for a different verb for each.

In Claude Managed Agents (beta), these jobs are scheduled deployments, created with `POST /v1/deployments`. The remaining deployment operations also use `POST`, aimed at the deployment's own path or a sub-path:

```
POST /v1/deployments/{deployment_id}
POST /v1/deployments/{deployment_id}/pause
POST /v1/deployments/{deployment_id}/unpause
POST /v1/deployments/{deployment_id}/archive
POST /v1/deployments/{deployment_id}/run
```

The first line is UpdateDeployment, which changes the configuration. The `/archive` route deserves care, because it is terminal and leaves the deployment immutable. Every request carries `anthropic-beta: managed-agents-2026-04-01`.